**Q: Suppose I open the Microsoft 365 card for Claude Desktop and change nothing under Access. What will Claude be able to do? Could it send email as someone?**

It couldn't send email, since the defaults are read-only. When you first open the card on the Claude for Government Config page, eight Microsoft Graph permissions marked **Default** are already selected under **Access**:

```text
Mail.Read
Mail.Read.Shared
Calendars.Read
Calendars.Read.Shared
Files.Read.All
Sites.Read.All
Chat.Read
OnlineMeetings.Read
```

Together they give read-only access to the signed-in member's mail, calendar, files, sites, Teams chat, and online meetings. Pre-selected doesn't mean approved: each one must also be added and approved on the Microsoft Entra app registration. The connector stays read-only unless you select at least one write permission, such as `Mail.Send`.